**An older dependency holding back Java tracing**

A university course-scheduling system uses the Anthropic Java SDK. Its developer registered an OpenTelemetry tracer provider, the object that creates spans and hands them to an exporter, but the SDK's spans never reach it. Requests also arrive at the Claude API without the application's trace context.

In Java, either symptom points to the same cause: some other dependency in the project is setting `opentelemetry-api` to a version below 1.57.0. At that level the Anthropic Java SDK may fail to send spans to the registered provider or fail to pass trace context to the API.

The remedy is to upgrade `opentelemetry-api` to 1.57.0 or later. Check which version the build actually resolves, since the lower version comes from another dependency rather than from the tracing code.